Financial Analysis & Performance covers pages 21-24 of the initiating-coverage skill's report template in Anthropic's anthropics/financial-services repository. The template's layout principle for these pages says they should be "VERY DENSE", with 5-7 charts interspersed with financial tables. Each page should carry multiple elements, meaning a table plus 1-2 charts.